For people who want to connect to Looker and use LookML to interact with their data, the Claude plugin marketplace on claude.com lists a plugin built for that purpose. It carries the "Anthropic verified" label on its listing page. The plugin is simply called Looker, the same name as the service it connects to.